Choosing a Zoom OAuth approach starts with asking whether the integration acts for a Zoom user or needs no user consent. The OAuth environment variables reference in the Zoom plugin for Claude (GitHub repository `anthropics/knowledge-work-plugins`) gives advice for each case. When the integration acts on behalf of a Zoom user, the recommended choice is the Authorization Code flow. Where user consent is not required, the reference points to Server-to-Server OAuth, abbreviated S2S OAuth.